**My Claude Sonnet 5.5 agent sometimes needs an answer from the user halfway through a long job. How do I get its question on screen word for word?**

Give it a tool whose job is sending the user a message. Longer notes that Claude Sonnet 5.5 writes between tool calls reach your client as summaries in `thinking` blocks, so a tool is the route for exact text partway through a turn, such as a question it needs answered or a code snippet.

Two details matter. Tell the model to use the tool only for that kind of content. Also declare the tool in the first request of the session, so the `tools` list (`Tools` in the C# and Go SDKs) doesn't change later.